In the Claude PHP SDK, `delete` on `$client->beta->sessions->resources` is the beta call that detaches a resource from a Managed Agents session. A resource here means something attached to the session, such as a file. The two IDs are passed in different ways: the resource ID goes in positionally, and the session ID goes in under the name `sessionID:`.

```php
$client->beta->sessions->resources->delete($resource->id, sessionID: $session->id);
```